**Q: We'd like a Workspace's stored data encrypted with our own key. Can I attach a test key first and swap in the real one afterwards?**

Don't start with a test key, because the attachment is permanent. In the Claude API's Create Workspace request (`POST /v1/organizations/workspaces`), the optional `external_key_id` is the ID of a customer-managed encryption key (CMEK) configuration, and data stored for the Workspace is encrypted with the referenced key. The field is write-once: after a key is attached, it cannot be detached or replaced.

CMEK must be enabled for your organization before you can set the field, and key configurations are created with the External Keys API.

```json
{
  "name": "Workspace Name",
  "external_key_id": "ekey_01SDCCSbTxrXDpWc1phhtcfK"
}
```